**How many clocks do I need to set when I put a slow tool behind Claude's async tools?**

Three, and your application picks all of them. The first limits the slow work itself, so that every call ends. The second limits one wait; the Python tutorial loop for the Messages API (`claude-opus-5-6`) uses `MAX_WAIT_SECONDS = 600`, passed as `max_wait_seconds` on the `wait` tool. The third limits how long the loop waits after Claude ends its turn with a call running; the tutorial uses `MAX_IDLE_SECONDS = 1800`. Make that third limit longer than your slowest tool takes. After swapping in real work, also confirm that the cleanup code at shutdown can still stop it, child processes included.